Some organizations let Claude move connector text by way of a file, which keeps that text out of the conversation itself. A Claude Enterprise organization reading a remote (cloud) session through the Compliance API should check both tool inputs and tool results for it. This advice does not carry over to local session transcripts, which leave the file text entries out. In remote transcripts, the text normally shows up as additional `text` entries at the end of the `tool_result` block.